Two folders with similar names, such as `/notes/` and `/notes_backup/`, can sit in the same Claude Managed Agents memory store (public beta; a set of text files that outlasts any one session). To list only the first, scope the listing with a prefix that ends in a slash. The prefix `"/notes/"` takes in `/notes/a.md` and leaves out `/notes_backup/old.md`. The parameter that accepts this prefix is `path_prefix`, on the Claude API Python SDK method `client.beta.memory_stores.memories.list`.